**Everything an agent returns is "output" in some sense. How do I tell which Claude Managed Agents sessions deserve an outcome?**

Ask whether the session's job is one deliverable. An artifact, a report, a PR or a dataset qualifies, and such a session should start with `user.define_outcome`, the Managed Agents beta event that sets a task plus a rubric and has the harness iterate, grade and revise. A reply or a short answer doesn't qualify and stays on plain `user.message`.

Arriving as a request doesn't settle it either way. When each request turns into its own deliverable, as with a PR per issue, that request still gets an outcome in its session. When each request just gets answered, as in Q&A or support, it does not.